When looking for the ready-made IAM policies that control access to Claude Platform on AWS, the word to look for is `Anthropic` rather than `Claude`. Each policy name opens with `Anthropic` and closes with `Access`, while the IAM actions themselves use a different, lowercase namespace, `aws-external-anthropic`. Spelled exactly, the AWS managed policies are `AnthropicInferenceAccess`, `AnthropicSelfHostedEnvironmentAccess`, `AnthropicReadOnlyAccess`, `AnthropicLimitedAccess`, and `AnthropicFullAccess`, five in total.